A media group with two Anthropic organizations wants to save effort by pointing both at one storage bucket. The infrastructure lead also asks whether they could swap that bucket later, or drop it altogether.

In Enterprise Frontier Safeguards (EFS, in beta) on Claude Platform, using your own bucket is called customer-owned storage, and it can be undone only in part. Changing to another bucket is allowed. Stopping use of the bucket is allowed too, but it takes the workspace off EFS. Adopting customer-owned storage can also permanently turn on Access Transparency, which records Anthropic personnel access to covered data. As for sharing, a bucket should be planned for one Anthropic organization only, so the group should not build its design around a common bucket.